Perseus Vault, the persistent-memory plugin for Claude, installs with one shell command. The command uses `curl` to fetch `scripts/install.sh` from the `main` branch of the Perseus-Computing-LLC/perseus-vault repository on GitHub and pipes the script to `sh`:

```
curl -sSf https://raw.githubusercontent.com/Perseus-Computing-LLC/perseus-vault/main/scripts/install.sh | sh
```

This is the one-line install given in the plugin's Claude marketplace listing.